**Q: Our advisers spend a lot of time getting ready for client meetings. Is there anything in Anthropic's financial-services repository for that, and how would our system kick it off?**

There is: the `meeting-prep-agent` template in anthropics/financial-services, part of the wealth-management vertical, prepares a briefing pack before every client meeting. If you deploy it as a Claude Managed Agent, your system sends it a steering event, the message that directs the agent's session, containing a client ID and a meeting's event ID:

```
Briefing pack for <client-id>, meeting <event-id>
```

Under the main agent are three leaf workers named profiler, news-reader and pack-writer. The `Write` tool is held by pack-writer and by neither of the other two.